Transparent reporting, the publishing requirements of the Consolidated Standards of Reporting Trials (CONSORT), and queries from regulatory authorities are the three reasons a trial keeps data on people who consented but failed screening. The minimum covers demography, details of the screen failure, eligibility criteria and any serious adverse event (SAE). This requirement is stated in the customizable example text of Section 5.4 Screen Failures in the NIH-FDA Phase 2/3 clinical trial protocol template, found in the clinical-trial-protocol skill of Anthropic's anthropics/healthcare GitHub repository.